`claudeMd` and `claudeMdExcludes` are Claude Code settings that affect the CLAUDE.md instructions loaded as memory, and they differ in both direction and scope. `claudeMd` adds content: it injects organization-wide CLAUDE.md instructions and works only in managed settings, the configuration an organization deploys. `claudeMdExcludes` leaves content out: it skips specific CLAUDE.md files when memory loads, and it can go in user, project, local or managed settings.